Sending identical reference material with every API call means the model would process the same content again and again. Storing that reused content avoids the repeated work, and reading it back from storage (a cache hit) is priced at a fraction of the normal input rate, with the figure depending on the model. Anthropic advises enabling this Claude Platform feature, prompt caching, in that situation.